**Q: Say I ask the lead-finder skill in Anthropic's Small Business plugin for a certain number of leads and there aren't enough good ones. Does it fill the gap with weaker companies?**

The skill's instruction is not to pad the list. Any lead scoring below 4 is left off entirely, even if that means falling short of a target count. The score in question combines three components, each rated 0 to 10: fit at 40%, signal at 40% and reachability at 20%.

The skill's scoring guide gives its reason directly: "Including weak rows to reach a target count is the fastest way to make the ranking meaningless, and the ranking is the product."